**Worked Example: Mapping Anthropic's Three Stated Aims to Claude Products on AWS**

Suppose a company that already runs on Amazon Web Services (AWS) wants to see how Claude would fit its teams. Anthropic names three aims for Claude on AWS: giving a team a thinking partner, building agents, and shipping AI products to customers. It says the offering joins its frontier models, which are focused on safety, to the customer's AWS account, billing, and procurement controls, on AWS scale and uptime meant for enterprise workloads.

*Step 1: General staff.* The company could start with Claude Enterprise in AWS Marketplace, the Claude Apps option, which provides secure products for employees and is billed through AWS Marketplace.

*Step 2: Staff who produce deliverables.* Under that option Anthropic presents Claude Cowork. In Anthropic's description, Claude researches, builds polished, on-brand deliverables, and shows its work. The employee then reviews the result, edits it, and decides what ships.

*Step 3: Engineers.* Also presented there is Claude Code, which works in any IDE (integrated development environment) or terminal and supports refactors, debugging, test coverage, and legacy code.

*Step 4: API access.* For its own agents and products, the company could weigh the account of Jonathan Echavarria, a Principal Research Scientist quoted on Anthropic's Claude on AWS page. He said Claude Platform on AWS, a Claude API option, simplified access to Claude and improved the experience for users like his organization's Claude Code engineers. It also offered a practical path for bringing further frontier AI capabilities into cybersecurity and engineering workflows, he said, within the existing cloud operating model.